**`increaseRequests.retrieve` and `increaseRequests.list` (Anthropic TypeScript SDK, beta)**

`client.beta.organization.spendLimits.increaseRequests.retrieve(spendLimitIncreaseRequestID)` reads one spend limit increase request with GET /v1/organizations/spend_limit_increase_requests/{spend_limit_increase_request_id} and returns `BetaSpendLimitIncreaseRequest`. `increaseRequests.list({ ...params })` sends GET /v1/organizations/spend_limit_increase_requests and returns `BetaSpendLimitIncreaseRequestsPageCursor`. Although these beta methods of the Anthropic TypeScript SDK are nested under `spendLimits`, their HTTP path is not nested under `spend_limits`.

```ts
client.beta.organization.spendLimits.increaseRequests.retrieve(spendLimitIncreaseRequestID)
// -> BetaSpendLimitIncreaseRequest
client.beta.organization.spendLimits.increaseRequests.list({ ...params })
// -> BetaSpendLimitIncreaseRequestsPageCursor
```